The CFO of a media group asks for one table: each current employee, their monthly Claude cap, where it comes from, and what they have used. The developer expected to stitch several lookups together.

For Claude Enterprise organizations, the Spend Limits API answers with `GET /v1/organizations/spend_limits/effective`, which requires the `read:spend_limits` scope. It returns a `data` array with one row per current member, plus a `next_page` pagination cursor:

```json
{
  "data": [
    {
      "scope": { "type": "user", "user_id": "user_01AbCdEfGh" },
      "actor": {
        "type": "user_actor",
        "user_id": "user_01AbCdEfGh",
        "name": "Jane Smith",
        "email_address": "jane@example.com",
        "deleted": false
      },
      "amount": "50000",
      "currency": "USD",
      "period": "monthly",
      "source": { "type": "seat_tier", "seat_tier": "enterprise_standard" },
      "spend_limit_id": "spl_01XyZaBcDeFgHiJkLmNoPq",
      "period_to_date_spend": "31402.5"
    }
  ],
  "next_page": "page_..."
}
```

The `actor` object supplies name and email, `amount` is the cap in cents for USD ($500.00 here), `source` names the level the limit resolved from, and `period_to_date_spend` is the spend so far.